# Briefing: the memo that `/ip-clause-review` delivers

**Subject.** This briefing covers the layout, handling and sourcing of the memo produced by the `/ip-clause-review` skill in the ip-legal plugin of Anthropic's claude-for-legal repository.

**Layout.** The template begins with the work-product header, followed by the review date, the company's side for IP (Granting / Receiving / Both) and the governing law. Six sections follow: a two-sentence bottom line with issue counts by severity and the named approver, the assignment gap check, clauses grouped from Critical to Low, cross-clause consistency, the jurisdiction note and approval routing.

**Handling.** The agreement may be privileged, confidential or both, and the memo inherits that status. Its header comes from `## Outputs` in `~/.claude/plugins/config/claude-for-legal/ip-legal/CLAUDE.md` and differs by user role. The memo circulates only within the privilege circle, and the header is stripped before any external delivery.

**Citations.** Each statute, regulation, case or treatise carries a tag showing its origin:

- `[Westlaw]`, `[statute / regulator site]` or the MCP tool name marks a citation retrieved from a legal research connector.
- `[web search — verify]` marks a web-search citation.
- `[model knowledge — verify]` marks one recalled from training data.
- `[user provided]` marks one taken from the counterparty draft or house files.

Citations tagged `verify` carry higher fabrication risk and should be checked first. Tags are never stripped or collapsed.

**Thin research.** Under the "No silent supplement" rule, Claude is told to report what it found and stop when the configured research tool returns few or no results for a needed rule. It may not fill the gap from web search or model knowledge without asking. It offers four options: broaden the query, try another research tool, search the web with tagged results, or flag the point as unverified and stop. A lawyer decides whether lower-confidence sources are acceptable.